`"none"`, `"client_secret_basic"` and `"client_secret_post"` are the three `type` values of `token_endpoint_auth`, which sits in the `refresh` block of an `mcp_oauth` vault credential in Claude Managed Agents (beta). The first is for a public OAuth client with no secret. The other two are for confidential clients and carry `client_secret`, sent by HTTP Basic auth and in the request body respectively.

```
{type: "none"}
{type: "client_secret_basic", client_secret: "..."}
{type: "client_secret_post", client_secret: "..."}
```